**Certificate rotation on Claude apps gateway**

Rotating or renewing the TLS certificate of a Claude apps gateway, the self-hosted gateway for Claude Code, affects developers because the CLI pins that certificate per hostname. Before the change, publish the new SHA-256 fingerprint beside the current one. After the change, developers signed in through `/login` must run `/login` again and accept the trust prompt. If the gateway policy includes settings that need approval, each developer also sees that approval dialog again after accepting the new certificate.